**Q: I've built plenty of integrations and my instinct is one dedicated tool per use case. Is that the right design for a Claude agent?**

For agents, the best practice points the other way. Claude Academy's course on Claude with Google Cloud's Vertex AI calls this the key insight for building effective agents: provide reasonably abstract tools rather than hyper-specialized ones. An abstract tool does something general, such as running a command or reading a file, and Claude can combine it creatively with others. A hyper-specialized tool solves one specific problem. Claude Code follows this design. It has generic tools such as `bash`, `read` and `edit`, has no dedicated "Refactor" or "Run Tests" tool, and handles those jobs by combining the basic ones.